To size the reasoning allowance for a chess-coaching app on Claude Haiku 4.5, a developer has been counting the characters of printed reasoning and dividing by four. The estimate is a guess, and a real number would settle the matter.

The Messages API response provides one. `usage.output_tokens_details.thinking_tokens` reports how many tokens Claude spent thinking on that request.

This field is the tool for tuning extended thinking, the deprecated setting in which `thinking.type: "enabled"` comes with a `budget_tokens` value. That budget is a target which the model may stop well below, so the configured figure doesn't reveal actual use. By logging `thinking_tokens` across easy openings and hard endgames, and comparing answer quality, the developer can raise or lower `budget_tokens` on evidence, staying at 1,024 or above.